**Comparing retired and current Opus and Sonnet models on one batch workload**

Older budgets for the Message Batches API may still name retired Claude models. The comparison below applies each model's listed batch rates to a single job of 10 million input tokens and 2 million output tokens, assuming the same token counts everywhere. MTok stands for million tokens.

| Model | Input / MTok | Output / MTok | Job |
| --- | --- | --- | --- |
| Claude Opus 4.1, Opus 4 (retired) | $7.50 | $37.50 | $150 |
| Claude Opus 5, 4.8, 4.7, 4.6, 4.5 | $2.50 | $12.50 | $50 |
| Claude Opus 5.6, 5.5 | $2 | $10 | $40 |
| Claude Sonnet 4.5, Sonnet 4 (retired) | $1.50 | $7.50 | $30 |
| Claude Sonnet 4.6 | $1.50 | $7.50 | $30 |
| Claude Sonnet 5.6, 5.5, 5 | $1 | $5 | $20 |

In the Opus family the gap is wide, since the retired models list three times the rate of Claude Opus 5. In the Sonnet family, the retired pair lists the same rate as Claude Sonnet 4.6, and the price falls only with Claude Sonnet 5 and later.

A listed price does not mean that a model can be used everywhere. A retired model may still be available on other cloud platforms, and each one has its own exceptions:

- Claude Opus 4.1 is retired except on Claude Models on Google Cloud (Google managed) and Bedrock.
- Claude Opus 4 is retired except on Claude Models on Google Cloud (Google managed).
- Claude Sonnet 4.5 is retired except on Amazon Bedrock (bedrock-runtime).
- Claude Sonnet 4 is retired except on Claude Models on Google Cloud (Google managed).